A `wag` credential, for the workload authorization grants beta in Claude Managed Agents on the Claude API (available by request), sets `type` to `wag` and includes `mcp_server_url`, the server's `https` URL as declared on the agent. Two more fields, `scope` and `aud_tenant`, are optional, and the MCP server's documentation says which to set. An example `auth` object:

```json
{
  "type": "wag",
  "mcp_server_url": "https://mcp.example.com/mcp",
  "scope": "tickets:read"
}
```

These fields are immutable. Changing any of them requires replacing the credential.